**Placement of tool results in an async tool loop (Claude Messages API)**

The results helper is the part of an async tool loop that writes `tool_result` blocks into the `messages` history. Async tools let a slow call run in the background and report later, so one call can receive more than one result. The helper checks what came last. When a response from Claude follows the most recent results, it appends a new `user` message. When no response follows them, it puts the new results in that same `user` message, and a newer result for a call replaces the older one there.